`Variant[]` is the type of `variants`, a required array in the hillclimb v2 `state.json` that an adapter hands to the eval report renderer on Claude Platform. The array has a positional rule: the baseline comes first. Arrays in this file preserve their order, so the sequence an adapter writes is the sequence the state keeps.

```json
"variants": [
  { "id": "baseline" },
  { "id": "v1" }
]
```